**The deck in the Train the Trainer kit**

The deck is one of three pieces in Claude Academy's AI Fluency for pK-12 Train the Trainer kit, alongside the facilitator guide and the learner workbook. It contains the full workshop, laid out slide by slide, and it comes ready to project. A facilitator uses it as the presentation that pK-12 educators see during an AI Fluency session.